All Claude Tag sessions in one scope, such as a Slack channel, begin by running an identical setup script from the environment that scope uses. An error in it is therefore shared across those sessions, and the order of repair matters: correct the script in the environment settings first, and only then mention Claude in the affected thread for another attempt. Claude flags the problem with a message that begins "Session failed to start: the environment's setup script exited with an error."